Standing instructions and the message that starts a run live in different files when Claude Managed Agents resources are synced with `ant apply`. Text such as "You review pull requests" is a system prompt, so it forms the body of `agents/<name>.md`. Text such as "Review yesterday's pull requests" is a `user.message` kickoff, so it forms the body of the scheduled deployment (beta) file, `deployments/<name>.md`. If the deployment starts with an Outcome kickoff instead, its body is left blank, and the two forms are not combined. The kickoff then sits in the frontmatter as `initial_events`.